"Feels like a lifeline for small businesses" is what many merchants say about Sidekick, an AI-enabled commerce assistant, according to a Director of Applied AI at the company behind it. In his account, pairing Claude with Vertex AI is what helps that company empower millions of merchants through the assistant. The speaker is Andrew McNamara, whose testimonial appears on Anthropic's Claude on Google Cloud page.